A graduate student studying automated programming has seen many assistants finish a single function. She is looking for a case where an AI carries a project over hours, through several stages, with nobody steering it.

The archived anthropics/riv2025-long-horizon-coding-agent-demo repository, built for AWS re:Invent 2025, was made to show this. Its ONBOARDING.md says the project demonstrates long-horizon agentic software engineering, meaning an AI agent that can independently navigate a multi-hour, multi-phase development workflow without human intervention. The phases it names run in order: infrastructure → backend → frontend → tests → deployment. The agent works with real development tools along the way, among them Git, CDK, Playwright and DynamoDB. When she cites the example, she should attribute this description to the project's own onboarding guide, since it is the repository's statement of the problem it addresses.